A deal with no activity date was read as fresh and the pipeline as clean, when in fact nobody had ever touched it. Such records vanish from lists of neglected deals because comparing dates quietly skips blank fields. The remedy is to place records with missing dates ahead of even the oldest-dated ones and give them a distinct name. Anthropic's Small Business plugin sums this up as "empty is not fresh" in its shared file `absent-is-not-zero.md`.